**Q: `httpx2.alias_httpx()` throws `RuntimeError` at startup. Why? Did I call it twice?**

A second call isn't the cause, because calling `httpx2.alias_httpx()` twice is a no-op. The function raises `RuntimeError` when something has already imported `httpx` or `httpcore` before it runs.

The function exists to make those two module names resolve to `httpx2` and `httpcore2` process-wide, which helps applications moving to `anthropic` Python SDK 1.x, whose HTTP layer is `httpx2`. This order fails:

```python
import httpx   # imported too early
import httpx2

httpx2.alias_httpx()  # RuntimeError
```

Move `import httpx2` and the alias call to the very top of your application's entry point. The rule covers anything in the process, so check whether another package you import earlier loads `httpx` or `httpcore`.